**Still warned about losing `/workspace` despite a claim size**

An operator running CMA sessions on Kubernetes in `direct` mode may set `-workspace-claim-size` and still be warned that a suspend discards `/workspace`. The cause is a `workspace` volume in the SandboxTemplate whose source is something other than a persistentVolumeClaim; a configured size does not silence the warning, since the template's volume stays in use. Backing that volume with a persistentVolumeClaim makes it pass the direct-path storage check in the `cma-dispatcher` preflight.